Collecting the reasons for prompt cache misses across a whole conversation takes five steps per turn in Python: add the user message, call the Claude API, inspect the result, store the assistant's `content`, and remember the response `id`. Both `response.diagnostics` and its `cache_miss_reason` can be `None`, so `type` is read only when neither is.

```python
import anthropic

client = anthropic.Anthropic()
SYSTEM = "You are an AI assistant analyzing a large document. <document>...</document>"
messages, prev_id, reasons = [], None, []

for question in ["What is the thesis?", "What evidence supports it?"]:
    messages.append({"role": "user", "content": question})
    response = client.beta.messages.create(
        model="claude-opus-5-6",
        max_tokens=1024,
        cache_control={"type": "ephemeral"},
        system=SYSTEM,
        messages=messages,
        diagnostics={"previous_message_id": prev_id},
    )
    d = response.diagnostics
    if d is not None and d.cache_miss_reason is not None:
        reasons.append(d.cache_miss_reason.type)
    messages.append({"role": "assistant", "content": response.content})
    prev_id = response.id
```

This is the threading pattern for cache diagnostics with `client.beta.messages.create` in the Anthropic Python SDK.